# Troubleshooting: a Claude Code plugin survives `claude plugin uninstall` on Windows

**Applies to:** Claude Code on Windows, for plugins installed at project or local scope.

**Symptom.** `claude plugin uninstall` reports success, yet `claude plugin list` or the `/plugin` panel continues to show the plugin.

**Cause.** Claude Code keeps its install records in `installed_plugins.json`. That file held two records of this plugin for the project folder, each with the folder's path spelled a different way. A single uninstall removes just one of the two.

**Confirm it.** Run this in your shell:

```shell
claude plugin list --json
```

Look at `projectPath` on the row that remains. It spells the folder differently from the place where you ran the uninstall, for example `c:\work\app` for `C:\work\app`.

**Fix.** Repeat the uninstall from the same folder with the same `--scope`. For a project-scope install:

```shell
claude plugin uninstall <name>@<marketplace> --scope project
```

This second run finds no record under its own spelling of the path, so it removes the record under the other spelling. Run `claude plugin list --json` once more to verify that the row has disappeared.

**Older versions.** Before Claude Code v2.1.295, the second run fails with `Plugin "<name>" is not installed in project scope`. If you see that, run `claude update` and then uninstall again.

**Related behavior.** Folder and scope also matter for `claude plugin update`. Each run changes the block of one scope only, and at project or local scope you run it from the folder of every project that uses the plugin.